While setting up a recipe-scaling agent for a catering company, a developer switched off most of its tools and left it able to read files. Now the agent can work out a 200-guest shopping list, yet no list file ever shows up for download.

In Claude Managed Agents (beta), output files are ones the agent itself writes to `/mnt/session/outputs/`, where the Files API captures them automatically. Creating them takes a tool that can write: either the `write` tool or the `bash` tool must be enabled. With both turned off, the agent has no means of producing an output file, however clearly the prompt asks for one.

The developer should enable `write` or `bash`; one is enough. A tool's `enabled` setting goes on its `configs` entry in the agent toolset. The agent can then save `/mnt/session/outputs/shopping-list.txt` for the app to list and download.